**Internal use**, the answer in Anthropic's Verification Portal for accounts that provide assistants, coding help, or data analysis to you or your team, is a requirement for some access levels. Those levels work only with a linked cloud account that carries this answer. The portal can ask for the classification while you link an AWS account or a Google Cloud project.